**Tallying a flock from a distant snapshot**

Volunteers using a birdwatching log submit pictures of shorebird flocks, often sideways, grainy, or cropped to about 150 pixels. The developer, Ingrid, has been storing whatever total Claude Haiku 5.5 (`claude-haiku-5-5`) reports as the official count.

Vision on the Claude API can estimate numbers, but two known limitations apply to Claude's image understanding. First, it may hallucinate or err on images that are poor in quality, rotated, or very small, meaning under 200 pixels. Second, its object counts are approximations, and they are most likely to be off when many small objects fill the picture, as hundreds of distant birds do.

Ingrid has the app turn photos upright, ask for a larger original when one arrives under 200 pixels, and label the model's number as an estimate. Volunteers confirm or correct it before it enters the log.